**Q: Show me a full PHP session-create call for Claude Managed Agents with an uploaded CSV attached from the start.**

A file mount pairs the uploaded file's ID with a path, and it goes in the `resources` array:

```php
use Anthropic\Beta\Sessions\BetaManagedAgentsFileResourceParams;

$session = $client->beta->sessions->create(
    agent: $agent->id,
    environmentID: $environment->id,
    asyncTools: ['type' => 'enabled'],
    resources: [
        BetaManagedAgentsFileResourceParams::with(
            fileID: $file->id,
            mountPath: '/data.csv',
        ),
    ],
);
```

`$file` is the result of `$client->files->upload()`. The agent must already exist: create it once during setup and reuse its stored ID for each session. `$environment` is an environment that you created earlier. This `::with()` form needs PHP SDK 1.0.0 or later, as earlier versions require a `type:` argument on most `::with()` calls.